**`input_transformations` is the contract for thinking drops**

`input_transformations` is the Claude API response field that reports dropped `thinking` blocks under preserved thinking. It appears when the request carries the beta `thinking-binding-controls-2026-08-01`. A separate diagnosis header may accompany a drop, but that header is best-effort and unpublished. When the two disagree, trust the body: an entry for a drop in `input_transformations` counts as a drop even if no diagnosis header came with the response.